Anthropic's May 2026 Claude Cowork usage study drew on a rate-capped sample, meaning sessions were collected up to a fixed maximum number per hour rather than as a fixed percentage of traffic. Anthropic said two things follow. The sampled session and organization counts (1.2 million sessions from more than 600,000 organizations) do not reflect total Cowork usage or growth. Usage during busier hours of the day is also somewhat underrepresented relative to usage during quieter hours.